# PR Steward and pull requests opened by bots

PR Steward, which attempts to fix failing checks and resolve merge conflicts on pull requests, isn't limited to pull requests from people. It can also handle those that another service's bot opens, such as the dependency updates from `renovate[bot]` or `dependabot[bot]`. When a check fails on one, PR Steward can start by itself and attempt a fix. This works only for repositories on github.com, and only for bots that the repository lists in its `.claude/skills/steward/SKILL.md` file. Adding branch rules, turning on PR Steward, and adding the repository should all be finished before a bot is listed.

Listing a bot is a trust decision. The standard is that its pull requests deserve the same trust as those of a teammate with write access. A mirror or import bot whose pull requests carry outside contributors' commits is an example of one to omit.

The reason lies in how PR Steward reproduces a failure. It checks out the pull request's branch and can run the repository's installs, builds, and tests, which means the updated dependency's code executes wherever PR Steward runs. A check from a dependency scanner, or from another tool that blocks packages, can be the failure that starts PR Steward. In that case, it might install a version that CI refused.

Dependency code can execute even earlier. An environment's setup script can run on the pull request's branch before Claude Code launches. If the script installs the repository's dependencies, the updated package's code can run before PR Steward begins its work. Ahead of listing a bot, restrict PR Steward's environment and credentials to what building and testing the code requires.